**The `mode` field of `WebSearch` in Claude Code hook input**

`mode` is an optional string in the `tool_input` that Claude Code passes to a hook for the `WebSearch` tool, and it sets the search type. The value `"standard"` requests a lighter search, while `"extended"` requests the full search. Some sessions don't send `mode` at all, and a call that lacks it runs the full search. The field requires Claude Code v2.1.282 or later.

```json
"tool_input": {
  "query": "react hooks best practices",
  "mode": "extended"
}
```